**Is Claude's OpenAI SDK compatibility layer some beta thing that might break? And do I lose anything by staying on it?**

It isn't a beta. The compatibility layer, which lets official OpenAI SDKs call Claude, has stable status on the Claude API, and Anthropic intends to keep it fully working and free of breaking changes. Anthropic's priority, though, is how reliable and effective the native Claude API is. The native API gives the best experience and the complete feature set, namely PDF processing, citations, thinking and prompt caching. If your project depends on full access to those features, build it on the native Claude API.